**`ANTHROPIC_API_KEY` for the Claude Agent SDK**

`ANTHROPIC_API_KEY` is the environment variable that holds the API key used to authenticate the Claude Agent SDK, in Python or TypeScript. The key comes from the Claude Console and is set in the shell where the agent will run.

On macOS or Linux:

```bash
export ANTHROPIC_API_KEY=your-api-key
```

In Windows PowerShell:

```powershell
$env:ANTHROPIC_API_KEY = "your-api-key"
```